**Registry, Inspector, Tool Filtering and Server Identity in MCP governance**

Registry, Inspector, Tool Filtering and Server Identity share a category in Model Context Protocol (MCP) governance: all four were listed as examples of Working Groups, the groups that collaborate on deliverables. Discussion-oriented topics such as security in MCP and auth in MCP were given as examples of the other category, Interest Groups. The listing appears in SEP-1302, a Standards Track proposal from 2025-08-05 that has reached Final status and is retained as a historical record.